User profile creation comes first in the order of steps for attributing Claude API traffic. The user profile for an end customer has to be created, with `POST /v1/user_profiles`, before you send any request bearing its ID, and many teams do this during onboarding. Next, the ID goes on every request made for that customer. The last step is verification: check that the customer's requests really do carry the ID.